**Rollout note: search behavior when adding CMEK to Claude Enterprise**

*Scope.* This note plans the search-related parts of adding a customer-managed encryption key (CMEK), the organization's own key for encrypting covered Claude Enterprise data.

*Timing assumption.* We will not treat the key as active the moment it is added. It can take up to a day to take effect, and data written before then is encrypted with Anthropic's key. Indexing under our key applies to chats and project files that are added or updated after the key is in effect.

*Setup day.* Members should hear in advance that material they add on the same day as the key might not show up in search until someone next updates it. A team planning a large upload of project files can schedule it for after the key has taken effect.

*Date condition.* Should the key go in before December 10, 2026, a longer window applies: content added from setup up to that date might likewise be missing from results until its next update. The announcement will state which case we are in.

*Mobile apps.* Members will be asked to bring Claude for iOS to 1.260916 or later and Claude for Android to 1.261123 or later. Earlier builds send chat search terms in the request URL, where logs outside our key might record them, and updating keeps those terms out of it.

*Support briefing.* The help desk will receive the key setup date, so it can compare reports of missing search results against these windows.